**Global instructions in Claude**

Global instructions are standing instructions that a user writes for Claude. Once written, they are included in Claude's context in every chat, so Claude reads them whatever the conversation is about. They differ from the system prompt in authorship: Anthropic writes the system prompt, while the user writes the global instructions. Both appear in all chats, and both take up room in the context window each time.